The reference custom tool loop, the async Python pattern for answering tool calls in Claude Managed Agents, uses the session's own events as its record of where each call stands. Its `track` function stores every tool-use event that it sees, as in the excerpt below. Keeping state this way is what allows the loop to reconnect or restart. One exception to a clean resume remains: a tool that was running when the process died runs again, so tools need to be safe to repeat.

```python
match event.type:
    case "agent.custom_tool_use" | "agent.tool_use" | "agent.mcp_tool_use":
        calls[event.id] = event
```